Sign-in to an MCP server in Claude Desktop on 3P can fail because the app refuses the OAuth callback's referrer. The authorization URL's host is accepted as a referrer, and other hosts have to be listed. To fix the failure, look in the app log, which records the host that was turned away, and put that hostname into the server's `managedMcpServers` entry. The setting that holds such hostnames, as one space-separated string, is `oauth.additionalRedirectReferrerHosts`.